If a newcomer is unable to sign in to Claude for Government, one cause is that no rule yet covers them, and sign-in stays blocked until such a rule is added. These rules, which place each person in an organization (a group sharing seats and policies), are called routing rules. Editing them deserves care, since people with existing accounts can be moved when a rule changes.